Before her technicians start using an AI assistant with their device management platform, a service desk lead has two questions. Could a junior technician gain more access than he has today? And could a simple lookup change something by accident?

The listing for the LogMeIn Resolve connector for Claude addresses both points. The connector acts on behalf of the signed-in technician and stays within that user's existing Resolve permissions, so a junior technician working through Claude is limited to what his own Resolve account already allows. According to the listing, read actions never change data, which covers plain lookups. Creates, updates and session actions are treated differently: the listing says they are for the user to approve. A technician who asks Claude to open a ticket or start a remote support session therefore approves that step himself.